Fearing that two customers' video-subtitle jobs would overwrite each other's temporary files, a developer wrote code that builds a fresh sandbox configuration for every upload. Hundreds of near-identical configurations have piled up, and none has gone away by itself.

In Claude Managed Agents (beta), that workaround is not needed. An environment, the saved sandbox configuration, can be shared, and every session still gets a sandbox instance of its own. Filesystem state is never shared between sessions. In the Python SDK, both jobs can reuse one ID:

```python
job_a = client.beta.sessions.create(
    agent=agent.id,
    environment_id=environment.id,
)
job_b = client.beta.sessions.create(
    agent=agent.id,
    environment_id=environment.id,
)
```

The isolation also means `job_b` cannot pick up files that `job_a` wrote in its sandbox. The leftover environments remain because an environment persists until it is archived or deleted, so the developer has to do one of those.